# Models and model metadata in the Anthropic Ruby SDK

Between October and November 2026, the Anthropic Ruby SDK gained new model identifiers and more information about each model.

## New model identifiers

Version 1.77.0, released on 2026-10-07, added `claude-haiku-5-5`, and typed tool calls for the computer and browser toolsets shipped alongside it. About a month later, on 2026-11-09, version 2.7.0 added two more models: `claude-fable-5-2` and `claude-mythos-5-2`.

## Describing models

The `/v1/models` endpoint returns model objects, and 1.77.0 extended them in three ways. The endpoint received lifecycle stage fields and a filter on lifecycle stage, so a listing can be narrowed by stage. Model objects received a `line` field. Model capabilities, the part that states what a model supports, began to cover web search and code execution.

Capabilities grew again in 1.80.0 (2026-10-15), when `between_tools` joined the thinking types listed there. An application that wants to know whether a model offers that thinking type can read it from the capabilities, starting with that version.

## Speed on Messages

Version 1.80.0 also changed Messages on both sides of a call. Requests gained a `speed` parameter, and usage data gained `usage.speed`. One further change in that release concerned spending instead of models: a Console organization's usage-tier spend cap began to be returned as a spend limit, and that limit is read-only.

## Review

A model picker that filters by lifecycle stage and shows web search support needs at least 1.77.0. One that also displays `between_tools` needs 1.80.0, and SDK support for `claude-mythos-5-2` begins at 2.7.0.